Java and Rust developers who register identity providers or manage federation rules for Claude Platform's Workload Identity Federation write identical accessor chains: `client.organization().federation().issuers()` for providers and `client.organization().federation().rules()` for rules. A PHP developer doing the same Admin API work writes `$client->organization->federation->issuers` and `$client->organization->federation->rules`. In C# or Go, the names are capitalized, giving `client.Organization.Federation.Issuers` and `client.Organization.Federation.Rules`. In all five SDK languages, issuers and rules hang off a `federation` level below the organization.